Reading a business's country, currency and financial year from its books takes a different call in each product. Xero uses two, `get_organisation_info` and `get_organisation_financial_year`, while QuickBooks uses `company_info`, Zoho Books `get_organization`, and MYOB `myob_get_financial_year_dates`. On NetSuite, `ns_getSubsidiaries` supplies country and currency, and the owner is asked for the year end should the connector not expose it. These five mappings are given to Claude by `smb-onboard`, the onboarding skill in Anthropic's Small Business plugin.